Tracking when a matter's record was last touched is the job of the `last_updated` field in the log file `~/.claude/plugins/config/claude-for-legal/litigation-legal/matters/_log.yaml`. After an event is logged, that field is set to today's date, or to the event's own date when the user overrode the default. Any other field changes from the update are applied to the same file. These writes are defined by `/matter-update`, a skill in the litigation-legal plugin from Anthropic's anthropics/claude-for-legal repository.